Until an attorney, GC, managing partner or executive committee has reviewed, adapted and approved it, a draft AI policy is not to be adopted, distributed, posted or relied on. Which of those approves depends on the governance team entry in the team's practice profile. The restriction is printed beneath the heading "DRAFT FOR INTERNAL LEGAL REVIEW — NOT FOR DISTRIBUTION", and inside the draft a `[review]` flag sits on each choice point. This labeling is specified by the policy-starter skill in the ai-governance-legal plugin, part of Anthropic's claude-for-legal GitHub repository.